**Q: Our third-party Claude Desktop users sign in to Azure AI Foundry by typing a code on a Microsoft page. Can they get a normal browser login instead?**

Yes, through `inferenceFoundryAuthFlow`. Claude Desktop v1.19367.0 (2026-07-07) added this key for third-party (3P) deployments to choose how interactive Microsoft Entra ID sign-in for Azure AI Foundry runs. It launched with two values. `device-code` is the default and shows a code to enter at `microsoft.com/devicelogin`, which is what your users see. `browser` opens the system browser for an authorization-code (PKCE) sign-in, so that is the value you want. A third option, `broker`, followed in v1.24012.0 (2026-07-21) for Windows and macOS only; it signs in through the native account broker on Windows or Company Portal on macOS.